Looking in your Claude data export for a previous version of a usage summary, after a newer one was made for the same months? It won't be there. When a newer monthly recap replaces an older recap for an identical period, Claude's app hides the older one and leaves it out of the export. The monthly recap is the report under Reflect in Settings, offered on Free, Pro, Max, and Ultra plans but not on Team or Enterprise plans.